At a regional publisher, an automation lead named Gustav is configuring an editorial agent and wants it set up for work that involves more than one agent. He isn't sure which part of the request body covers that.

The setting he needs is the `multiagent` field of the Create Agent request (`POST /v1/agents`) in the Claude API's Managed Agents beta. Anthropic's example request turns on multiagent workflows with this object:

```json
"multiagent": {
  "type": "multiagent_20261001",
  "workflows": {
    "type": "enabled"
  }
}
```

Two `type` keys appear at different levels. The outer one is `multiagent_20261001`, and the inner one, under `workflows`, is `enabled`. The whole object sits at the top level of the body beside `model`, `name`, `system` and `tools`. Gustav sends it with `anthropic-beta: managed-agents-2026-04-01`, which the endpoint requires.